**An audit trail for MCP tasks on the receiving side**

Three moments in a task's life were singled out for audit logs: when it is created, when it completes and when it is retrieved. The side that runs the task, called the receiver, SHOULD record those events, and it SHOULD add the session or authentication context to the log entries whenever it has one. These recommendations come from SEP-1686 (Tasks), the Model Context Protocol proposal dated 2025-10-20 that describes the experimental tasks feature of the `2025-11-25` specification. It is kept as history, and later protocol changes are not reflected in it.